**The work item's `secret` and memory stores**

`secret` is the per-session credential carried by a work item in Claude Managed Agents (beta) self-hosted environments, and `EnvironmentWorker` uses it to download the session's memory stores. If the session has stores attached, memory support is enabled on the worker, and the work item arrives without this `secret`, the item fails. The worker does not fall back to running the session without memory.